`@JsonPropertyDescription("First number")` on a public field becomes that property's `description` inside `input_schema` when the Claude API's Java SDK generates a tool for the tool runner, its beta helper for executing Claude's tool calls. Its class-level counterpart, `@JsonClassDescription("Add two numbers together")`, becomes the `description` of the tool itself. Both are Jackson annotations imported from `com.fasterxml.jackson.annotation`, and they supply the explanatory text Claude sees.

```java
import com.fasterxml.jackson.annotation.JsonClassDescription;
import com.fasterxml.jackson.annotation.JsonPropertyDescription;

@JsonClassDescription("Add two numbers together")
static class CalculateSum {
    @JsonPropertyDescription("First number")
    public double a;

    @JsonPropertyDescription("Second number")
    public double b;
}
```